DLP, SIEM, identity and eDiscovery are the four categories of security and compliance tooling that Anthropic cited as examples when it introduced 28 integrations for Claude. DLP stands for data loss prevention, SIEM for security information and event management, and eDiscovery for electronic discovery. Tools in categories like these connect to Claude through the Compliance API integrations, some of which were in preview or coming soon at announcement.